**Q: Some rows in my connector usage export show an unreadable id where the name should be. How do I find out which connector that is?**

Look at `connector_display_name`. In the Claude API's Get Connector Usage response (`GET /v1/organizations/analytics/connectors`, for Claude Enterprise organizations with a `read:analytics` API key), some rows carry an opaque connector id in `connector_name`. For those rows, `connector_display_name` holds a human-readable name, resolved at request time from your organization's connectors, including connectors that have since been removed. It can be null, for example when the id cannot be resolved.

`connector_name` remains the row's stable key for sorting and pagination. You can still search by the readable name, because `filter[]=connector_name:{value}` also matches these rows by display name.